**Worked example: an account asks again about a feature timeline**

Suppose a customer, Acme Corp, asks for a second time when a feature will arrive. A support agent runs the customer-research skill from Anthropic's customer-support plugin:

```
/customer-research What did we tell Acme Corp last time they asked about this?
```

The skill first has Claude identify the type of research. It recognizes four: a customer question needing an answer, an issue investigation into a reported problem, account context, and topic research on a general support subject. This request concerns history with a specific customer, which makes it account context.

Searching proceeds through ranked tiers of sources. Tier 1, official internal sources, carries the highest confidence. It includes the internal-facing product roadmap with its feature timelines and priorities, cloud storage holding internal documents, specs, guides and past research, and, if connected, the knowledge base of product docs, runbooks, FAQs and policy documents.

Tier 2, organizational context, is where earlier answers to Acme Corp might be recorded. CRM notes hold account notes, activity history, previous answers and opportunity details. A connected support platform holds previous resolutions, known issues and workarounds, and meeting notes belong to this tier as well. Tier 3, team communications, adds chat, email correspondence and calendar notes such as agendas and post-meeting notes.

Because the findings will answer a customer, further instructions apply. Claude is to flag that the answer involves product roadmap, which, like pricing, legal and security topics, may need review. It should note if the answer differs from what may have been communicated previously and suggest appropriate caveats. It then offers: "Want me to draft a response to the customer based on these findings?"